**Worked example: a graded valuation model with Claude Managed Agents (Python)**

An analyst wants one thing from a Managed Agents session (beta): a DCF spreadsheet for Costco. A single deliverable points to `user.define_outcome` as the opening event. Had the analyst wanted an assistant to field finance questions all day, plain `user.message` would be right, with no per-answer outcome, checker agent or client re-check loop.

The session itself is ordinary:

```python
session = client.beta.sessions.create(
    agent=AGENT_ID,
    environment_id=ENVIRONMENT_ID,
    async_tools={"type": "enabled"},
    title="Financial analysis on Costco",
)
```

Next comes the outcome, meaning the task plus the Markdown rubric (`RUBRIC_MD`) that defines when it is finished:

```python
client.beta.sessions.events.send(
    session_id=session.id,
    events=[
        {
            "type": "user.define_outcome",
            "description": "Build a DCF model for Costco in .xlsx",
            "rubric": {"type": "text", "content": RUBRIC_MD},
            "max_iterations": 5,
        }
    ],
)
```

The server echoes this event on the stream, adding an `outcome_id` and a `processed_at` value, and the agent starts on the spreadsheet.

Suppose the first version misses two rubric criteria. The grader, a separate evaluator whose context window is independent of the agent's, scores the iteration and passes those two gaps back. The agent revises and the grader scores again. The cycle stops once the spreadsheet meets the rubric, once `max_iterations` is hit, or if the work is interrupted.

Here the limit is 5. The field is optional: without it the limit would be 3, and the analyst could have raised it as far as 20.